**Q: How do I opt just a handful of Claude API calls into strict handling of stale thinking blocks, to see the damage?**

Set a field on those calls. Preserved thinking ties each `thinking` block to the conversation that produced it, and `thinking.block_binding.prefix_mismatch_behavior` is the per-request opt-in to enforcing that tie. It works together with the beta header:

```http
anthropic-beta: thinking-binding-controls-2026-08-01

{"thinking": {"type": "adaptive", "block_binding": {"prefix_mismatch_behavior": "drop_block"}}, ...}
```

This combination is what you use to measure what enforcement costs. The header alone does not enforce anything: on a request that gets no error, it only lists failing blocks as `thinking_mismatch_allowed` entries. The field alone, without the header, currently returns a 400.